**Medallion and the problem of undocumented payer rules**

Medallion is a company that automates provider credentialing, licensing, and payer enrollment for healthcare organizations. Anthropic profiled it, together with Insight Health and Tennr, in the article "How healthcare organizations use Claude Tag," dated September 14, 2026. Claude Tag is a beta product that brings Claude into Slack as a teammate: someone mentions @Claude in a channel, and it reads the thread, uses the connected tools, does the work, and reports back.

The difficulty in Medallion's business is that much of the work rests on rules that are arcane and undocumented. Some payers require a minimum number of credentialed providers before a group can enroll, and engineers have to know which ones. Regulations also vary by state, and there are dozens of similar questions. An engineer cannot codify a process into Medallion's product until these questions have answers.

Historically, the answers lived with a small group of in-house healthcare domain experts. Because core product development decisions depended on what those few people knew, they formed an ongoing human bottleneck.

Claude Tag now sits in that loop. An engineer who has a payer-rules question asks it in Slack, and Claude Tag replies by drawing on three kinds of material: past expert responses, historical data, and unstructured internal resources. Anthropic's article describes the result as breaking the knowledge silo, since the expertise accumulates in the Slack channel instead of in one person's head.